**Q: Aren't "re-engagement" and "win-back" just two names for one template in the email-sequence skill of Anthropic's Marketing plugin?**

They are separate templates. Re-engagement is 3-4 emails over 10-14 days: "We miss you" with a compelling reason to return, a value reminder highlighting what recipients are missing, an incentive or exclusive offer, and a last chance with a clear deadline. Win-back is 3-5 emails over 30 days: a friendly check-in asking what went wrong, what is new since they left, a special offer or incentive to return, a feedback request (even if they do not come back), and a final goodbye with the door open. The `email-sequence` skill treats both as starting frameworks to adapt to the user's goal and audience.